A cURL call to the Claude Enterprise Spend Limits API passes the Enterprise Admin API key in `x-api-key`, and it also has to state which API version it uses. If such a call fails, the error follows the shape that is standard across the Claude API, and the `request_id` in the body is what support should be given. The version goes in the `anthropic-version` header, which is required on each request and which the SDK and the `ant` CLI send for you.